**My code treats `workspace_id == null` as the default workspace and checks for `"not_available"` geos. That still holds on the new analytics endpoints, right?**

Neither check survives the move from the legacy Usage and Cost API. For Claude Console organizations, the Usage and Cost Analytics API (beta) reports the default workspace under its real `workspace_id` instead of `null`.

Placeholder values went the opposite way. Usage with no inference geo used to show `inference_geo: "not_available"`, and usage with no tier showed `service_tier: "standard"`. Both fields are now `null` in those cases. The old string still works as a filter: `inference_geos[]=not_available` matches the rows that have no inference geo. Claude Enterprise organizations differ, since their `workspace_id` is returned as `null`.